**First week with Claude, and my manager wants a ticket routing prototype plus some evidence that it works. Which Anthropic tool do I open first?**

Open the Claude Console at https://platform.claude.com/dashboard. You can start building a Claude ticket routing workflow there and start evaluating it as well, which covers both halves of your manager's request. Have a sample set of historical support tickets ready for testing, since that is a prerequisite for routing tickets with Claude. For more example code and detailed evaluation guidance, use the classification recipe at https://platform.claude.com/cookbook/capabilities-classification-guide alongside the Console. Connecting the prototype to your live ticketing system is a further step, which requires wrapping the routing script in a service.